For a local newsroom, a developer is building a research agent on Managed Agents that should work through city council minutes and budget tables. The material is already stored with Anthropic, and the open question is how the agent gets at it. Files uploaded with Claude Platform's Files API reach Managed Agents in two ways. The developer can mount files in the session's sandbox, or refer to a file by its `file_id`, the unique ID returned at upload, in a `user.message` event.

For example, the budget tables could be mounted in the sandbox, while a reporter's question about one set of minutes travels as a `user.message` event naming that file's ID. Usage differs by product: the Messages API instead refers to a `file_id` in a `document`, `image`, or `container_upload` block.